**Can code revoke a fellow admin's membership?**

In a Claude Console organization the answer is yes, provided the call is authenticated with the right credential. Even then success isn't universal: for a few organizations the response is a 400 error, and switching credentials doesn't change it. Offboarding code should treat that error as a sign that the person still has access. The call in question is a member removal request to the Admin API, which manages organization members programmatically.